Before committing a sprint to it, the product manager at a chain of toy stores wants to see two things working on a laptop: a chat helper that steers parents toward the right gift, and a back-office helper for the staff who manage stock and prices. The developer has only a blank repository so far.

Claude for commerce covers both. It is Anthropic's open-source blueprint for commerce agents, with a shopping agent that customers use inside an app and a merchant agent for the people running the store. The developer clones it from GitHub at https://github.com/anthropics/commerce-agents, which holds the code, setup instructions and safety documentation, and runs both agents locally. The retail example supplies a storefront and a merchant portal over fictional data for the demo. The blueprint is a reference implementation to fork and adapt, not a supported product or hosted service.